# Version reference: three tool error behaviors that differ across Claude Code releases

An error from an older Claude Code install may not match what a current one shows. These three cases involve MCP (Model Context Protocol) servers or the permission prompt tool.

**Before v2.1.284: no wait after a resume.** A resumed session can reach a tool call while the MCP server behind it is still on its first connection attempt. Earlier versions failed that call at once. From v2.1.284, Claude Code holds the call for the server and returns `No such tool available` only if the wait ends with the tool still missing.

**Before v2.1.310: a timeout with no explanation.** In non-interactive mode, an MCP server can ask for input in the middle of a tool call, a step called elicitation. If the time limit passed with no answer, the older result ended at `timed out after <N>s`. The current result names the cause and instructs Claude:

```text
MCP server "<name>" tool "<tool>" timed out after <N>s. The server asked the user a question, and no answer came before the time limit. Do not call this tool again in this turn. Tell the user that the server's question got no answer, and wait for their reply.
```

**v2.1.86 through v2.1.206: an empty `updatedInput` was required.** The tool passed to `--permission-prompt-tool` replies with one text block, and its text is `{"behavior": "allow"}` or `{"behavior": "deny", "message": "<reason>"}`. An `allow` object gains `updatedInput` when the tool wants to alter the input. Within that range of versions, keeping the input also took an explicit field:

```json
{"behavior": "allow", "updatedInput": {}}
```